**We're moving from the Claude API to Amazon Bedrock. I assumed refusal billing was only defined for the first-party API. Do I need to learn different rules?**

You don't. The pricing rules for Claude refusals (declined requests) and fallback (retrying them on another model) apply on every platform. They are listed as stable on each of these:

- Claude API
- Amazon Bedrock
- Amazon Bedrock (bedrock-runtime)
- Claude Platform on AWS
- Claude Models on Google Cloud (Anthropic managed)
- Claude Models on Google Cloud (Google managed)
- Microsoft Foundry

The logic you already use to decide which refusals are billed, based on the refusal category and on whether output was produced, carries over to Bedrock.